**Lab exercise: one environment, two sandboxes**

This lab uses the Python SDK with Claude Managed Agents (beta, header `managed-agents-2026-04-01`). It assumes an SDK `client` and an existing `agent`. An environment defines a sandbox configuration, and a session runs the agent in a sandbox built from it.

*Step 1: create the environment.* The agent installs packages and calls one external host, so the `networking` value below opens `api.example.com` plus the package manager hosts, a set of public registries and code hosts.

```python
environment = client.beta.environments.create(
    name="lab-two-sessions",
    config={
        "type": "cloud",
        "networking": {
            "type": "limited",
            "allowed_hosts": ["api.example.com"],
            "allow_package_managers": True,
        },
    },
)
```

*Step 2: start two sessions.*

```python
first = client.beta.sessions.create(agent=agent.id, environment_id=environment.id)
second = client.beta.sessions.create(agent=agent.id, environment_id=environment.id)
```

*Step 3: test isolation.* Have the agent write a file in `first`, then look for it in `second`. The file is absent, because every session gets a sandbox instance of its own and filesystem state is not shared.

*Step 4: see what is already there.* Ask the agent which tools it finds. Cloud sandboxes come with common language runtimes, databases and command-line tools preinstalled.

*Step 5: log the configuration.* Environments have no versions. If this one were updated frequently, only a record that you keep yourself would show which configuration a given session used.

*Step 6: clean up.* The environment persists until it is archived or deleted.

```python
environments = client.beta.environments.list()
env = client.beta.environments.retrieve(environment.id)

# Option A: read-only, no new sessions
client.beta.environments.archive(environment.id)

# Option B: remove it
client.beta.environments.delete(environment.id)
```